**I put `anthropic-beta: managed-agents-2026-04-01` on every Managed Agents request. For memory stores I just add the memory header next to it, right?**

No, that combination fails. Memory store endpoints in Claude Managed Agents have their own beta header, which replaces the general one:

```
anthropic-beta: agent-memory-2026-07-22
```

A memory store request that carries both `agent-memory-2026-07-22` and `managed-agents-2026-04-01` returns a 400. If your HTTP client applies the Managed Agents header globally, exclude it from memory store requests and send only the memory header.

With the Python or TypeScript SDK, you don't need to set anything by hand. Calls under `client.beta.memory_stores.*` get `agent-memory-2026-07-22` automatically, while calls for agents, environments, sessions, vaults, deployments and deployment runs get `managed-agents-2026-04-01`.